When an application already holds a skill's ID and wants that one skill from Claude Platform, it puts the ID at the end of the Skills API path and sends a `GET` request:

```
GET /v1/skills/{id}
```

Here `{id}` is replaced with the skill ID, a value such as `skill_abc123`. This endpoint is named Get Skill. Retrieving a particular version of the skill is a separate operation, Get Version, with a longer path.